# Briefing: which Medicaid and payer data the fraud-detection skill can simply download

The fraud-detection skill in Anthropic's `anthropics/healthcare` repository mixes data with very different access terms. This briefing sorts four cases as its REFERENCE-DATA.md describes them. Detectors are the skill's numbered claim checks.

**Downloadable datasets.** Detector D23 uses NADAC, a drug acquisition cost dataset released weekly with a URL of the form `download.medicaid.gov/data/nadac-…-<MM-DD-YYYY>.csv`. Detector D16 uses State Drug Utilization Data, a data.medicaid.gov dataset that is annual and broken out per state × NDC × quarter, where NDC is the drug code.

**Downloadable with a license limit.** The OpenSanctions feed of state Medicaid exclusions is under CC-BY-NC, a non-commercial license. A production deployment should instead obtain the underlying lists directly from each state's OIG or Medicaid Integrity page. ProviderTrust keeps an index of these sources at `https://www.providertrust.com/exclusion-sources/`.

**Gated.** T-MSIS TAF, the Medicaid claims benchmark, is not public. Access requires a DUA (data use agreement) through ResDAC. The DQ Atlas, which reports quality metrics, is public.

**Supplied by the customer.** Six tables have no public origin at all: `claims`, `claim_lines`, `claim_dx`, `members`, `enrollment` and `inpatient_stays`. They come out of the customer's claims system or 834 feeds and are mapped into `corpus.duckdb` by following `LOAD-CLAIMS.md`. The public reference layer never substitutes for them, so downloading more reference tables does not fill a gap in this payer data.